A logistics company is building a shipping news digest and has not chosen where to run Claude. Whichever platform it picks, Claude's web lookups must stay on a set of trade publications, both in one-off requests and in a planned agent.

Web domain restrictions do this with an `allowed_domains` or `blocked_domains` list on the `web_search` and `web_fetch` tools. Three platforms support the feature through both APIs: the Claude API, Claude Platform on AWS, and Claude Models on Google Cloud (Anthropic managed). On each of them, the Messages API status is Available and the Managed Agents status is Beta. Both cover all models.

On any of the three, the company sets `allowed_domains` on the tools in its Messages API requests. For the agent, it sets the field on the agent toolset entries and sends the `managed-agents-2026-04-01` beta header.